**The role has the right policy, yet STS still refuses to issue a token**

*My Lambda role allows `sts:GetWebIdentityToken`, but the call throws `OutboundWebIdentityFederationDisabledException`. I'm wiring up Workload Identity Federation for the Claude API. Is my policy wrong?*

The exception points at your AWS account, not at the role's policy. `GetWebIdentityToken` depends on an account-level flag called **Outbound web identity federation**, which is off by default. While it stays off, calls fail with exactly the `OutboundWebIdentityFederationDisabledException` you're seeing. To fix it, sign in to the AWS console, open **IAM**, select **Account settings**, and enable **Outbound web identity federation**. Then retry the call to obtain the token that your function exchanges with the Claude API.